**How do I confirm that my preinstall of Claude Desktop's remote server and Claude Code on a Linux SSH host is sound?**

Sign in as one of your SSH users, start `sh`, set `HELPER` (SSH helper version) and `CODE` (Claude Code version), and run:

```bash
P=/usr/libexec/claude-desktop-ssh
stat -c '%U:%G %a %n' / /usr /usr/libexec "$P" "$P/srv" "$P/srv/${HELPER:?}" "$P/srv/${HELPER:?}/server" "$P/ccd-cli" "$P/ccd-cli/${CODE:?}"
sha256sum "$P/srv/${HELPER:?}/server" "$P/ccd-cli/${CODE:?}"
```

Every `stat` line must start with `root:root` and show mode `755` or `555`. A stricter mode on `/`, `/usr` or `/usr/libexec` is fine as long as SSH users can enter the folder. Both checksums must equal the ones that you kept from the download. If any line differs, run neither file: correct the file or folder, then start the check again.